Balances, top holdings, gains and cash flows are where a custodian and a portfolio platform overlap. Balances mean total account value, securities' market value, and cash and cash investments, given per account and in total with an as-of date. Top holdings go by market value and carry any stale or unavailable price flag. Unrealized gain/loss is shown per account and for each position at an unrealized loss, and the review window's realized gain/loss is divided into short- and long-term. Flows are the window's completed deposits, withdrawals and distributions, large ones called out. Together these form the shared group in `/pre-meeting`, from Anthropic's Claude for Financial Advisors plugin.